`client.organization.service_accounts.workspaces` and `client.organization.workspaces.service_accounts` are two entry points to service-account workspace membership in the Anthropic Python SDK. The first, on the service account side, has `list`, `add` and `remove`. The second, on the workspace side, has `retrieve`, `update`, `list`, `add` and `remove`. Both use the `ServiceAccountWorkspaceMember` type, and `retrieve` and `update` exist only on the workspace side. Here `client` is the SDK client.

```python
client.organization.service_accounts.workspaces.list(service_account_id)
client.organization.workspaces.service_accounts.list(workspace_id)
```